A stored paging token that was cut short or edited will fail on the Compliance API's two paginated endpoints for local sessions (sessions on users' machines): the list and the messages endpoint. So will a token that came from another endpoint or another parent organization. The remedy is to take `next_page` exactly as the previous response gave it and send it where it originated, to the same endpoint and session. Claude Platform reports the failure as a 400 `invalid_request_error`:

```text
The page parameter is not a valid cursor for this request.
```